**How many breakpoints does one top-level `cache_control` give me on the Claude API?**

Exactly one. That field enables automatic prompt caching, and its single breakpoint has a 5-minute TTL (cache lifetime) by default, or 1 hour if you set `ttl: "1h"` on the field.

One breakpoint can't express a prompt with several stability boundaries, for instance tools that never change, context that is swapped daily and a conversation that changes each turn. Nor can it give one block an hour and another five minutes. Both cases call for explicit `cache_control` markers on content blocks. When mixing TTLs, put 1-hour entries before 5-minute ones, and keep in mind that a request has 4 breakpoint slots, one of which automatic caching takes.